User Intent is the first heading in the summary format of the Claude Cookbook's Python recipe "Session memory compaction", whose prompt has Claude condense a long conversation so that work can continue. Under this heading Claude records the user's original request together with any refinements, quotes key requirements directly, and captures the progression if the goal changed along the way. The prompt words it like this:

```text
## User Intent
The user's original request and any refinements. Use direct quotes for key requirements.
If the user's goal evolved during the conversation, capture that progression.
```